**`Authorization: Bearer` in Claude Tag Create Bundle Domain**

The `Authorization` header carries the API key in Anthropic's example for Create Bundle Domain, the beta Claude API endpoint that adds an allow or block rule to a Claude Tag Bundle. The key is sent as a bearer token and is read from the `ANTHROPIC_API_KEY` shell variable:

```bash
-H "Authorization: Bearer $ANTHROPIC_API_KEY"
```

The endpoint's HTTP 403 errors include `api_key_scope_missing` and `organization_level_scoped_api_key_required`, each reported in `error.details.error_code` of the response body.